After Noor updates `.envrc`, she wants Claude's next shell commands to use the new values without restarting. She got that working, then noticed the variables vanished once Claude ran `cd`.

Both halves are how Claude Code behaves. A FileChanged hook, which runs when a watched file changes on disk, has access to `CLAUDE_ENV_FILE`. Variables that the hook writes to that file persist into subsequent Bash commands. They last until the next CwdChanged event, which fires when a shell command in the main conversation changes the working directory; at that point Claude Code clears them.

To have variables after a move, Noor can add a CwdChanged hook, which has access to `CLAUDE_ENV_FILE` too, and write the values for the new directory there. The two events pair this way for per-directory environment tools like direnv.